Neither `ANTHROPIC_SERVICE_ACCOUNT_ID` nor `ANTHROPIC_WORKSPACE_ID` is a condition for activating the Anthropic SDK's direct environment-variable path for Workload Identity Federation, which trades an identity provider's JWT for an Anthropic token. Each variable still has a rule of its own. `ANTHROPIC_WORKSPACE_ID` is required when the federation rule is enabled for all workspaces or for more than one, and it is optional when the rule is bound to a single workspace. `ANTHROPIC_SERVICE_ACCOUNT_ID` may stay unset, but any value it carries must be the `svac_...` ID of the rule's target service account.